After an acquisition, an insurance-quoting product lives on two clouds, and one engineer must set aside machines for agent-run code in both an Amazon EKS cluster and an Azure Kubernetes Service (AKS) cluster. She hopes that one marking scheme works for both.

For self-hosted Claude Managed Agents, it does. Nodes that run sandbox pods carry the same label and taint on either cloud:

```text
label: cma.anthropic.com/sandbox-node=true
taint: cma.anthropic.com/sandbox-node=true:NoSchedule
```

What differs is the isolation underneath. On EKS, the nodes form a node group where gVisor's `runsc` is registered as a containerd handler named `runsc`, and the chart registers the `gvisor` RuntimeClass against that handler. On AKS, they form a node pool with Pod Sandboxing. For AKS, plan a test of the chart on the actual cluster before agents do real work there.